Getting the newest plugin versions from a marketplace depends on what kind of marketplace it is. For one you added in claude.ai, you pull the latest by selecting **Check for updates**. If you added it yourself and it comes from github.com, you also have the option of turning on **Sync automatically**. A marketplace synced by your organization follows a setting of its own, and auto-update for Claude Code's own marketplaces is configured separately.